**Q: Which credential for the Usage and Cost Analytics API?**

Use an Admin API credential. Two examples that qualify are an OAuth access token carrying the `org:admin` scope and an Admin API key.

This matters if you run an app on Claude Platform OAuth Linked billing (beta) and want each customer's usage in your back end, because other tasks there authenticate differently. Checking a customer's link status, or calling the Claude API's unlink endpoint, uses your app's operator service account. Unlinking through `auth.claude.com` uses your app's client authentication. Reading usage per user profile, the record that represents each customer in your organization, is the job that calls for the Admin API credential.